**Q: What is the "privilege waiver scan" in `demand-draft` looking for?**

It looks for sentences that would give away internal legal reasoning. The privilege waiver scan is the fifth item of the pre-draft gate, the checklist that the `demand-draft` skill runs before writing a demand letter. The skill belongs to the litigation-legal plugin in Anthropic's claude-for-legal repository. The item asks a yes-or-no question: "Will any sentence in the draft reveal the substance of our internal legal analysis (not just the conclusion)?" The line it draws is between the conclusion and the substance of the analysis behind it. If the answer is yes, the material must be rephrased before drafting.